Every Monday, Dmitri opens Sentry, scrolls through the errors his application logged over the weekend, and pastes them one at a time into Claude Code. He would rather have Claude find the bugs itself.

The existing server sentry-mcp fits this need. It is an MCP (Model Context Protocol) server, a program that links Claude Code to an external service, and it lets Claude automatically discover and fix bugs logged in Sentry. Claude Code has an MCP client built in, so Dmitri only has to register the server. He stops any running Claude Code session and runs `claude mcp add` with two arguments: a name of his choosing and the command that starts the server. When he restarts Claude Code, it connects automatically, and Claude can then use the server's tools to work on Sentry bugs.